**Settings in the file seem to be ignored**

An administrator connecting Claude Code to a Claude apps gateway may find that keys in the deployed settings file have no effect. This is the default on machines that receive settings by Windows Group Policy or a macOS configuration profile, where Claude Code disregards most of the file's keys. The fix is to copy every key, gateway login keys included, into the policy or profile. Removing `managed-settings.json` afterward would be a mistake: on Windows it serves Claude Code when the registry can't be read.